To get a commentary table explaining how account lines moved at month end, three sets of figures are supplied for one and the same scope: the actuals for the current period, the actuals for the prior period, and the budget. Those are the inputs of variance-commentary, a skill in the month-end-closer plugin of Anthropic's GitHub repository anthropics/financial-services, and the table is what it builds from them.